**Q: Our images already live on a web server. I assumed I could hand Claude a link to each one when calling it through Vertex AI. Does that work?**

Not according to the Claude Academy course on Claude with Google Cloud's Vertex AI, which states that images can be included as base64 encoding only. Base64 turns the binary contents of a file into a text string. Your code needs to obtain the image bytes, encode them, and put the string in the `data` field of an image block whose `source` has the type `base64`. In Python, with the encoded string stored in `image_bytes`:

```python
{
    "type": "image",
    "source": {
        "type": "base64",
        "media_type": "image/png",
        "data": image_bytes,
    }
}
```

The limit of 10MB per image is measured on the encoded result.